**Pitfalls listed by the Zoom plugin's team-chat skill for form submissions**

The team-chat skill of the partner-built Zoom plugin for Claude, in the GitHub repository anthropics/knowledge-work-plugins, lists two pitfalls for form submissions made through the Zoom Chatbot API, where forms inside cards collect user input. The first reads "Always validate types (dates, numbers) server-side," so a value meant to be a date or a number is checked on the server. The second reads "Treat submitted text as untrusted input."